Filing deadlines have to be worked out across different jurisdictions and different types of entity, and a corporate legal team may also want health audits run. Anthropic's Claude for Legal covers both tasks with the command `/corporate-legal:entity-compliance`. The agent it runs is called the Entity Compliance Tracker and belongs to the `corporate-legal` plugin. An attorney checks the computed dates before relying on them, because the plugin is no substitute for a lawyer.